**Resolved scope versus approved plan**

Resolved scope is the runner's own statement of what an eval pass will cover: case count × reps × model × estimated cost. In the `/claude-api hillclimb` loop for a Claude-powered app, the runner prints it before the pass so that it can be set against the plan the user approved. Should a dry run resolve a different number of cases than the plan specifies, the outcome is a stop, not a warning.